`get_current_datetime`, `add_duration_to_datetime` and `set_reminder` are the three example datetime tools that Claude Academy's course on building with the Claude API uses to explain agents, which are applications where Claude combines tools to reach a goal. `get_current_datetime` gets the current date and time. `add_duration_to_datetime` adds time to a given date. `set_reminder` creates a reminder for a specific time. The agent relies on Claude to combine them.